Asking Claude for just a "deck" or a "doc" produces a local file, not a Google one. To get a Google file, name the product, as in "make a Google Slides deck from these notes," or paste the link of an existing Google Docs, Sheets, or Slides file. A connector that is switched off does not end the request: Claude asks the user to connect it and carries on afterward. These steps open live editing, which runs on Claude's Docs, Sheets, and Slides connectors.